Three teammates disagree about how much to trust an automated upgrade of their SAPUI5 app. One wants it to run unattended, one wants to be asked along the way, and the QA lead wants to check the results herself. UI5 Modernization, a plugin on the claude.com marketplace for SAPUI5 and OpenUI5 applications, supports three verification modes that match these preferences.

- **Full autonomous** runs automated build/test with up to three self-remediation retries, meaning up to three further attempts to fix problems itself.
- **Half autonomous** runs build/test with user decision points.
- **Manual** is summary-only, for external verification.

The first teammate's choice is full autonomous, the second's is half autonomous, and the QA lead's is manual, since it gives her a summary and leaves verification to be done externally.